**`toolset_name` and `name` on browser calls**

`toolset_name` is set to `"browser"` on every `tool_use` block that the Claude API's browser use tool (`browser_toolset_20260801`) produces. Next to it, `name` gives the member, meaning the specific browser operation, and `input` contains that member's parameters only. There is no `action` field. A response carrying such blocks has `stop_reason` equal to `tool_use`.

```json
{
  "type": "tool_use",
  "id": "toolu_01UvHU5cDyTZ2vXKf5wCkPqR",
  "name": "read_page",
  "toolset_name": "browser",
  "input": { "filter": "interactive" }
}
```